JWKS discovery mode, written `"jwks": { "type": "discovery" }`, is the setting to use when registering AWS STS as a federation issuer for Claude API Workload Identity Federation (WIF). It fits because the account's STS issuer URL exposes a public JWKS (JSON Web Key Set) endpoint. Replace the `issuer_url` placeholder with the AWS account's own URL:

```json
{
  "name": "aws-sts",
  "issuer_url": "https://<uuid>.tokens.sts.global.api.aws",
  "jwks": { "type": "discovery" }
}
```